Theme is the Claude app setting that switches between light and dark mode. Changing it takes three steps:

1. Log in to your account and click your initials or name in the lower left corner.
2. Open Settings > Appearance. In the older Settings layout, open Settings > General.
3. Next to Theme, pick System, Light, or Dark.